How much rework does a Go weather-briefing bot for sailors need when the Claude Go SDK goes from v1 to v2, as part of moving to API version `2026-10-21`? Its author builds every turn with the SDK's helper functions and compares request bodies in tests.

The message-building code needs no edits. `NewUserMessage`, `NewAssistantMessage`, `NewBetaUserMessage`, and the `ToParam` methods of `Message` and `BetaMessage` work as before.

What changed is the type underneath. `MessageParam` was one struct with `Role` and `Content`, and it is now a union with one field per role:

| Field | Holds |
| --- | --- |
| `OfUser` | `*UserMessageParam` |
| `OfAssistant` | `*AssistantMessageParam` |
| `OfSystem` | `*SystemMessageParam` |

`BetaMessageParam` changes in the same way. The JSON that the SDK sends for messages is unchanged, with one exception that a byte-for-byte test could catch: keys in a beta system message come in a different order.